**Leftover folders after a rollback**

A teaching assistant named Olu uses a TypeScript agent, written with the Claude Agent SDK, to reorganize a course's starter code. The agent made a new `lessons/week3` folder, wrote files into it, and edited two existing exercises. Olu disliked the result and rolled it back. The exercises were restored and the new files were gone, but the folder was still there.

This is expected with file checkpointing, the SDK feature behind `rewindFiles()`. On a rewind, Claude Code deletes the files it created and restores the files it modified to their content at the checkpoint. The feature covers file content only: creating, moving, or deleting directories is not undone.

Olu removes the extra folder by hand. Had the agent moved or deleted a directory, a rewind wouldn't reverse that either, so directory structure has to be put back separately.